During code review on a property-maintenance ticketing app, a teammate asks how the server will know that a returning browser is the one it sent off to approve payment, and which landlord it belongs to.

Linked billing (Claude Platform OAuth, beta) handles this with two values that your back end creates first, as soon as the customer clicks the "Link your Claude organization" button. One is a `state` value. The other is a PKCE code verifier, a random secret that proves your back end started this approval.

Store both on the back end, tied to the browser session and to the landlord's record. The pushed authorization request to `auth.claude.com` then carries `state` and a code challenge made from the verifier. When the browser returns, a matching `state` shows that the same browser came back, and the verifier goes into the code exchange.